**Q: Must I hook up a calendar account before running the first example in Claude's "Build a tool-using agent" tutorial?**

No calendar is involved. Ring 1, the one-tool Python program, hardcodes the output of `create_calendar_event` so that the example stays self-contained:

```python
result = {"event_id": "evt_123", "status": "created"}
```

A real system would call its calendar API at this line. The program sends the value back to `claude-opus-5-6` in a `tool_result` block, and the expected reply is:

```text
I've scheduled your 30-minute sync with Alice and Bob for Monday, March 30 at 10am.
```

Because the result is a fixed stand-in, that confirmation appears even though the example has not created an event anywhere.